The support lead for a home-appliance repair chatbot is reviewing an alert workflow that keeps everything in-house: when the company's bucket is flagged, a ticket opens for the cloud team and nobody else is contacted. A second draft overcorrects and messages Anthropic every hour.

Neither matches the response to customer-owned storage events, which arrive through organization webhooks on the Claude API (beta). After an event, the workflow gets the bucket with `GET /v1/organizations/external_storage/{external_storage_id}` and the `anthropic-beta: efs-2026-10-01` header. If `status.healthy` is `false`, the company tells its Anthropic account team at once, one time for each failure. The reason for speed is that Sealed Safety Data that doesn't reach the bucket might be lost.

A second message is due when `status.healthy` is `true` again. With it, the account team can confirm whether Anthropic needs to recover data from the time the bucket failed.